During code review, a team lead at a music-lesson startup notices that their iPhone app switches on the teacher's camera and microphone in the same moment it asks to enter the call. She wants to know whether that timing matches the recommended order. It does not, according to the iOS lifecycle guide in the Video SDK skill of the partner-built Zoom plugin (knowledge-work-plugins repository). Step four of its operational sequence says: "Start local media after join success callback." Local media means the device's own outgoing audio and video, and the join success callback is the Zoom Video SDK's signal that the session was joined. The guide's flowchart also puts "Start/stop local media" directly after "Join session". Her review comment asks the developer to move the media start so that it waits for that callback to fire.